A freelancer built a used-car inspection assistant on Claude Sonnet 5.5 with the Messages API. It retrieves a vehicle's service history, receives an odometer figure lower than the previous year's, and goes straight to the price lookup without weighing the mismatch.

Reasoning between tool calls is called interleaved thinking. It belongs to adaptive thinking, so Claude determines for itself which results need more thought. When it moves on too fast, raising effort is one remedy; adding a line to the system prompt that asks for reflection is the other.

The freelancer should not treat every gap as a fault, though. Claude Sonnet 5.5, like the other models with this feature, often skips thinking when the next call is obvious. The cases worth fixing are results like the odometer reading. Added rounds of thinking are billed as output, then as input for the rest of the turn.